# Questions and answers on the `creating-financial-models` skill

**Where is the skill defined, and what is it for?**
It is a custom skill in Anthropic's claude-cookbooks GitHub repository, in the file `skills/custom_skills/creating-financial-models/SKILL.md`. The file is titled "Financial Modeling Suite" and opens with this front matter:

```yaml
---
name: creating-financial-models
description: This skill provides an advanced financial modeling suite with DCF analysis, sensitivity testing, Monte Carlo simulations, and scenario planning for investment decisions
---
```

DCF stands for discounted cash flow. The toolkit is aimed at investment analysis, valuation and risk assessment.

**Which scripts does it include?**
There are two. The DCF valuation engine is `dcf_model.py`, and the sensitivity testing framework is `sensitivity_analysis.py`.

**How much financial history does a DCF analysis need?**
The skill asks for 3-5 years of historical financial statements. It also needs assumptions for revenue growth, projections of operating margin, capital expenditure forecasts and working capital requirements. A terminal growth rate or exit multiple is required too, as are the risk-free rate, beta and market premium that make up the discount rate.

**What does a DCF analysis deliver?**
An Excel workbook holds the full model. The output also covers complete financial projections, free cash flow calculations, the terminal value computation, an enterprise and equity value summary, and implied valuation multiples.

**What modeling standards does the skill apply?**
It names separation of inputs, calculations and outputs; consistent formatting and structure; clear documentation of assumptions; error checking and validation; and version control with change tracking.